**Questions from users of Claude Desktop on 3P about local folders**

*Can Claude work on files stored on my computer?*
Yes. Claude Desktop on third-party (3P) handles local files directly, like standard Claude Desktop. You attach one or more workspace folders to a session. Inside them the agent can read, create, and modify files, and it can run code against them in the sandbox VM.

*Why was a folder already selected when I opened a new task?*
Your administrator listed it in `allowedWorkspaceFolders`, the managed setting for attachable folders, with `isDefaultSelected` set to `true`. Such a folder appears preselected on the new-task page and doesn't show the trust prompt. You can remove it.

*Why can't I attach a certain folder in the Claude tab?*
If your administrator listed roots in `allowedWorkspaceFolders`, folders outside them can't be attached there.

*Does that boundary carry over to Code sessions?*
For Claude's file tools it does: they can't open files outside the allowed roots. Plugin files are exempt, and so are Claude Code's own plan files when the session is local. Shell commands are a separate case, confined only by the Code sandbox.

*Why can't I add files to my project?*
In Claude Desktop 20.24353.0 or later, if the list doesn't include `~/Claude/Projects`, the app needs another listed folder in your home folder to hold project files. It won't use some kinds of folders, such as code repositories and Dropbox folders. When no listed folder is usable, files can't be added.